Plumbers dictate job notes into a quoting app, and the notes range from "replace tap washer" to a full re-pipe of an old house. The C# developer keeps a lookup table that guesses a reasoning allowance per job type, and it needs editing whenever a new type appears.

Adaptive thinking removes the table. In this mode Claude decides dynamically when to think and how much, and it is the recommended mode for Claude 4.6+ models. With the Anthropic C# SDK, an application on Fable / Mythos 5/5.1/5.2, Opus 4.6+ or Sonnet 4.6+ should use `ThinkingConfigAdaptive` in `MessageCreateParams` in place of a token budget:

```csharp
Thinking = new ThinkingConfigAdaptive { Display = Display.Summarized },
```

`Display.Summarized` opts in to readable thinking text. The budget class, `ThinkingConfigEnabled`, is deprecated on Opus 4.6 and Sonnet 4.6 and returns a 400 on Fable / Mythos 5/5.1/5.2, Opus 4.7+ and Sonnet 5+.